A team that needs schema-conforming output from Claude can get it through Anthropic's own API or through a cloud provider. On AWS, the choices are Amazon Bedrock, its bedrock-runtime variant and Claude Platform on AWS. Claude Models on Google Cloud is covered in both the Anthropic managed and Google managed forms, and Microsoft Foundry is covered too. On each of these, and on the Claude API, the feature is called structured outputs and is marked stable.